Silent data loss during an app upgrade is a risk that one Claude marketplace listing says it guards against: each upgrade is checked so that a change cannot lose the user's data unnoticed. Tamperproof serverless software, safe upgrades and no vendor lock-in are the terms the listing uses for the outcome. The claim belongs to Caffeine, which deploys the apps it builds onto the Internet Computer (ICP).